Any → Leadership is an escalation path in the customer-escalation skill of Anthropic's customer-support plugin (anthropics/knowledge-work-plugins repository). It can start from any tier, usually L2 (senior support) or a manager, and goes to support leadership or the executive team. The triggers are a high-revenue customer threatening churn, an SLA (service level agreement) breach on a critical account, a needed cross-functional decision, a required exception to policy, or PR or legal risk. The escalation should include full business context, revenue at risk, what's been tried, the specific decision or action needed, and a deadline.